Model sweeps, which run an eval suite across candidate models and effort levels, regularly surprise teams in two ways, according to Anthropic's commerce agents guide. First, a prompt is tuned to one model: a smaller model usually needs instructions the current one infers, and a larger one follows to the letter instructions the smaller one ignored. A few rounds of iteration on each candidate's failing cases should precede ruling it out. Second, a more intelligent configuration sometimes wins on latency, most commonly at p90 and p99, because it plans tool calls better and needs fewer rounds on the most complex requests.